During code review, a teammate flags an infrastructure change for a Claude-based fitness coaching app. The change gives Anthropic's account a single permission, to encrypt and decrypt, and applies it to the whole key ring.

Both details need fixing. For customer-managed encryption keys (CMEK) with Google Cloud KMS, in which the customer creates a key and Anthropic uses it, the service account `anthropic-cmek-client-us@gcp-anthropic-cmek-clients.iam.gserviceaccount.com` needs two roles:

* Cloud KMS CryptoKey Encrypter/Decrypter (`roles/cloudkms.cryptoKeyEncrypterDecrypter`)
* Cloud KMS Viewer (`roles/cloudkms.viewer`)

The grant should be scoped to the key itself, not to the key ring or the project. In the Google Cloud console, that means selecting the checkbox next to the key, opening **Permissions**, clicking **Grant access**, and checking that **Resource** shows the key. **Add another role** supplies the second role before **Save**. No service account address received by email or chat should ever be substituted.